**Briefing: quality controls in Anthropic's warehouse skill**

*Subject:* the rules on honesty, review and reporting in the warehouse skill skeleton from Anthropic's article "How Anthropic enables self-service data analytics with Claude", published June 3, 2026.

*Data integrity.* The skill gives Claude two prohibitions: never invent data or columns, and never make speculative assertions beyond what the data shows. It pairs them with three standing requirements: use safe division, flag limitations, and separate observations, phrased like "data shows X", from interpretations, phrased like "this suggests Y".

*Analysis practice.* Part 2 of the skill lists seven practices. Claude clarifies the ask before querying; shows its work, meaning filters, inclusions and exclusions, and freshness; clarifies denominators; considers sample bias; connects the finding to business impact; runs an adversarial SQL review; and reports with provenance.

*Review.* The sixth practice is marked MANDATORY. For every query, before the final answer, Claude spawns a separate reviewer sub-agent, shown as `[sql-reviewer]`. Any blocking finding has to be fixed and then reviewed again. Self-certification is not allowed.

*Provenance.* Every answer closes with a footer in this form:

```
**Source:** [semantic layer | governed table | raw exploration] ·
**Confidence:** [tier] · **Reviewed:** [reviewer ✓, round N] ·
**Freshness:** [max date in the data] · **Owner:** [owning team]
```

The Reviewed field records the reviewer and the round number, which ties the footer to the review step. Freshness is the maximum date present in the data, and Owner names the team that owns it.